The `google-cloud` feature of the Rust `anthropic` crate turns on support for Claude Models on Google Cloud (Anthropic managed), the Claude API that Anthropic operates and developers reach through a Google Cloud project.

```bash
cargo add anthropic --features google-cloud
```

```rust
let client = anthropic::platforms::google_cloud::Client::from_env()?;
```

The feature name has a hyphen, while the module `google_cloud` has an underscore. This Rust client is in beta.